**Q: Building a GitHub App by hand for the Claude Code Action. My understanding is that it needs a few repository permissions and nothing at the account level. Correct?**

Correct. The setup guide for anthropics/claude-code-action lists three repository permissions as the minimum for a manually created custom GitHub App, which is an app you create yourself to use in place of the official Claude app:

- Contents: Read & Write
- Issues: Read & Write
- Pull requests: Read & Write

All three must include write access, so a read-only setting on any of them falls short of the minimum. Under account permissions, none are required. The setting "Where can this GitHub App be installed?" is left to your preference.